# How Step 0 Routes a Request in k12-lesson-plan-creation

Step 0 of the `k12-lesson-plan-creation` skill, from Anthropic's anthropics/k12-teacher-skills repository, is called Route. It runs silently, before anything else, and gives Claude three jobs.

**1. Identify the subject and read its file.** Claude works out the subject from the prompt and any earlier conversation, then reads the matching reference file.

| Subject | Sample cues | Reference file |
|---|---|---|
| Math | CCSS-M codes, IM (Illustrative Mathematics) | `references/math.md` |
| ELA | CCSS-ELA codes (RL/RI/RF/W/L) | `references/ela.md` |
| Science | phenomena, NGSS Performance Expectations, OpenSciEd | `references/science.md` |
| Social studies | C3 inquiry arc, state social-studies standards | `references/social_studies.md` |

Reading the file is mandatory, and the skill labels drafting without it a critical failure. The file supplies the subject's clarify priorities, curriculum branching, grade-band structures, section structure, non-negotiables and what goes on each page. When the subject is genuinely ambiguous, or the prompt spans several subjects, Claude raises the question in Step 1, the clarifying step.

**2. Handle the curriculum.** Curriculum and subject pair one to one: Illustrative Mathematics goes with math, and OpenSciEd goes with science. Each subject file holds its curriculum's structures and language inline. For a curriculum that the file doesn't cover, Claude takes the file's "no curriculum named" path and does not fake curriculum-specific terminology.

**3. Check the connector.** Claude looks for Learning Commons Knowledge Graph tools, such as `find_standard_statement`, in the conversation. Their presence or absence decides the path taken in Step 2, where the lesson is grounded in standards. The skill works in either case.